Whenever Claude produces a report for him, Javier, an operations analyst, downloads it and then drags it into his Drive by hand. The Google Drive connector removes that step, because Claude can save the files it generates directly to Drive. This works only when code execution and file creation are enabled, so Javier should check that setting if the save isn't possible. The same connector covers the rest of his filing: it creates folders, uploads any file type with an optional automatic conversion to Google formats, and shares, moves, and trashes files. By default, outside Auto mode, Claude asks for his approval before each share, move, or trash action.